**`datums[].basis` in the claude-for-manufacturing geometry estimate**

`datums` is a list of objects in the geometry estimate contract of the claude-for-manufacturing plugin, each with a `label` (A, B, C), a `feature`, a `basis` and a `source_ref`. The `basis` is a required enum of two values. `stated` means the drawing identifies the datum feature. `inferred` means the datum was assigned from the dimension scheme, because the drawing references it without identifying its feature. Every `inferred` datum is shown at Gate 3, the point where the estimator confirms or declines the estimate.